A life scientist shaping a new project has to settle which choices are locked in and which can still change, for example the organism, the method or the application. Guidance for making that decision strategically is part of Anthropic's Bio-Research plugin, published in the knowledge-work-plugins repository on GitHub. The plugin's scientific-problem-selection skill carries it as a reference file titled "Skill 4: Parameter Fixation Strategy."